**`/usage` in Claude Code**

`/usage` is the Claude Code command that shows session cost, plan usage limits and activity stats. On a Pro, Max, Ultra, Team or Enterprise plan, the view also includes a breakdown of what counts against your plan limits. Behind a Claude apps gateway that tracks spend, it shows your spend through that gateway. The command has two aliases, `/cost` and `/stats`. They differ in one respect: `/stats` opens on the Stats tab.

```
/usage
/cost
/stats
```